**Q: Dynamic filtering happens in a sandbox, so I assumed I have to set that sandbox up. Which step did I miss when configuring Claude's web fetch tool?**

You missed nothing. Dynamic filtering is the process in which Claude takes web search or web fetch results and filters them inside the code execution environment, before they reach its context window. It does rely on code execution, as you guessed, but the Claude API handles the provisioning: whenever dynamic filtering runs, the API automatically supplies the code execution that the request needs for it.

So leave the code execution tool out of your request if dynamic filtering is the only reason you'd add it. The same holds for the web search tool.